**Tracking outgoing mail to clients**

Outgoing messages can be tracked in the email-agent demo (Anthropic's claude-agent-sdk-demos repository) by checking the recipient, notifying the user and adding a label. The TypeScript handler body of such a listener script looks like this:

```typescript
if (!email.to.includes("client")) return;
await context.notify(`Sent to client: ${email.subject}`);
await context.addLabel(email.messageId, "client-sent");
```

The `email` argument is the `Email` the user has sent, and `context` is the `ListenerContext` that supplies the actions. The event that fires when the user sends a message, and the value to put in the configuration's `event` field, is `email_sent`.